**Self-test: spending tokens well on Claude Opus 5**

The effort parameter sets how much Claude Opus 5 thinks. Try each question before reading its answer.

**1. A new project has no eval data yet. Which effort level comes first?**
Begin with `high`, the default on Claude Opus 5. Evals then show where `medium` or `low` keeps quality, and those levels should be used liberally because they are the main way to cut token cost and response time.

**2. When is `xhigh` justified?**
It is the step up for demanding coding and agentic work.

**3. Users say that answers run long. Will `low` effort fix this?**
Not dependably. Effort acts on the model's thinking and not on how much it says, so thinking volume can drop while the visible answer does not reliably get shorter. Length is controlled by an explicit instruction in the prompt.

**4. An agent must read dense engineering diagrams. Is the budget better spent on more thinking or on tools?**
Tools are the more cost-effective lever. Claude Opus 5 understands charts, documents and diagrams well, and its vision results are strongest when it can analyze, crop and visually verify its work in repeated steps.

**5. Which job shows the larger improvement over prior models: renaming a function in one turn or refactoring a large module?**
The refactor does. Claude Opus 5 is aimed at complex agentic coding and enterprise work, with special strength in long-horizon agentic tasks, and it stands out on larger refactors, multifile features and end-to-end feature work. It handles the single-turn edit well too, but the difference from earlier models is smaller.